An organization Anthropic hasn't yet approved starts with an application, and passing the feature on to customers needs Anthropic's approval for that use; otherwise it's for internal use only. Your agreement with Anthropic governs availability, for example the Service Specific Terms, the Commercial Terms of Service and the Internal use only terms. These conditions apply to Enterprise Frontier Safeguards, a beta feature on Claude Models on Google Cloud (Anthropic managed).